**Q: To be safe with older models like Claude Opus 4.7, should I just purge `role: "system"` messages from my conversation database?**

Don't purge them. Only select Claude models accept `role: "system"` messages, and Claude Opus 4.7 rejects them with a 400 error, but the fix belongs in the code that picks the model, such as your router. Keep the messages stored. For a request to a model that rejects them, leave them out and move any instructions or tool changes it needs to that request's top-level system prompt and tools.

On the Claude API, this temporary change is safe on models without preserved thinking. The prefix check, which tests whether content before a thinking block changed, skips those models and their blocks. Back on a model that accepts system messages, send the original history, system prompt, and tools.